An architecture firm's internal assistant uploads project briefs and registers reusable skills before its agent begins work. The developer writes raw HTTP requests, and she has been hunting for the special opt-in value that the upload and skill calls need, since her agent and session calls required one.

No such value is needed. The Claude Files API and Skills API are out of beta and need no `anthropic-beta` header. Her requests to them carry the `anthropic-version` header (for example `2026-10-21`) and the API key, sent in `x-api-key` or as `Authorization: Bearer <key>`.

The beta requirement stays with Claude Managed Agents itself: calls for agents, environments, sessions, vaults, deployments and deployment runs send `anthropic-beta: managed-agents-2026-04-01`, and memory store calls send `agent-memory-2026-07-22`. Her client can set the beta header for those endpoints and omit it for Files and Skills.